A new hire at a travel startup opens one of the team's widget HTML files and finds an odd comment on the first line of the script, followed by code that reads a global nobody seems to define. She wonders whether a file is missing. Nothing is missing. The files follow the widget templates of the `build-mcp-app` skill in the `mcp-server-dev` plugin (anthropics/claude-plugins-official), where each MCP app widget is static HTML with exactly one placeholder:

```js
/*__EXT_APPS_BUNDLE__*/
const { App } = globalThis.ExtApps;
```

When the MCP server starts, it replaces `/*__EXT_APPS_BUNDLE__*/` with the `@modelcontextprotocol/ext-apps/app-with-deps` bundle, rewritten so that it exposes `globalThis.ExtApps`. The global she could not find is created by that inserted code. The library is inlined this way because the widget iframe's CSP blocks CDN script imports.